**Guessing at event names**

Yusuf, a developer at a logistics firm, is extending Claude Code with his own code. He has been guessing at names for events and methods, then starting a session to see whether anything happens.

His project is a mod, a Claude Code plugin whose JavaScript or TypeScript entry file handles events (v2.1.287 or later). Two tools replace the guessing. The first is the set of type declarations that Claude Code writes beside the mod, which he can open and read. The second is the `claude plugin validate` command.

Together, the declarations and the command show the events and methods that his Claude Code version offers and what Claude Code reads from the mod's code. Yusuf reads the declarations before adding an event handler and runs `claude plugin validate` afterward.